**We'd like `evals/tuning/` for the folder and `runs.jsonl` for results. Any problem?**

*Starting fresh with `/claude-api hillclimb`, and we have house naming rules, so I wanted to check before the first run.*

Moving the folder is fine, and renaming the file is not. The working directory for an eval hill-climbing loop defaults to `.claude/hillclimb/<flow>/`, where `<flow>` names the flow being tuned, but it can sit wherever suits your repo, including `evals/tuning/`. What goes inside is fixed. The report generator reads that directory tree directly, so its file names and field names are an exact contract. Keep `results.jsonl`, `summary.json`, `_state.json`, `traces/`, `baseline/` and `v1/` under those names, and keep fields such as `train_ids` as they are spelled.